**Dream status `failed` (Claude Dreams API, beta)**

`failed` is the status of a dream that stopped with an error. A dream is an asynchronous Claude API job that writes a reorganized version of a memory store from past sessions. The dream's `error` field describes the failure, with a `type` code such as `timeout` or `internal_error` and a human-readable `message`. If the `outputs` array references a memory store, that store keeps what the dream wrote before it stopped. The array can also be empty, when the failure came before the dream recorded its output store.